Amara, a QA engineer at a utility company, sees a late-fee rule mentioned in the migration notes and in a test that someone marked as skipped. A colleague says that makes it covered. She isn't convinced.

Under the code-modernization plugin's `modernize-verify` command for Claude Code, she is right. A business rule counts as tested only when a test that ran and passed backs it. That happens in one of two ways. The rule's id, written like `RULE-017` or `rule017`, appears in the name of a passing test or of its class. Or a test file names the id on a line not marked skipped or pending, and that file's class passed.

A rule named only by a skipped, pending or failing test is labelled "named, not run". A rule that only the notes name is "claimed". Neither counts as tested, so Amara's late-fee rule remains a gap.